# Four misreadings of a compliance review item

The Claude API's beta Compliance API returns flagged messages from `GET /v1/compliance/review/items/{item_id}`. Several fields in the result are easy to misread.

**"On AWS, everything in `subject` was signed by AWS."** A `federated_actor` is the cloud identity behind a message sent through Claude Models on Google Cloud (Anthropic managed) or Claude Platform on AWS. On AWS, `subject` is the caller's session ARN, falling back to the IAM principal's ARN when there is no session. The final part of a role session's ARN is a session name that the caller may have chosen. The value that AWS signed is `provider.signed_principal`, found next to `account_id` in an `aws` provider. A `gcp` provider has `project_number`.

**"A provider is always `aws` or `gcp`."** Those are the two described types, but new ones can appear. The same is true of `actor`, `details`, `content`, `content_unavailable_reason` and `read_reason`, so a parser should accept a `type` value that it has never seen in any of them.

**"A `user_actor` is always the signed-in sender."** It may be that person. It may also be the user that the sending API key is linked to, or whoever created the key in a Claude Code Workspace.

**"The item is guaranteed until `content_expires_at`."** That timestamp tells you when to have read the item and saved any copy you need. Readability can end sooner.